**Copying Claude Tag domain entries between Bundles in Python: what about `match.condition`?**

*My script reads entries from one Bundle and adds them to another. Most show `None` for this field, but one has an expression in it.*

That expression can't be carried over through the API. In the Claude Tag API (beta, Claude Enterprise organizations only), `match.condition` appears in responses and holds an extra condition on the request, written in Common Expression Language (CEL). The API can't set it, so your copy would lack the condition. Flag that entry for review.

`None` is how Python shows that there is no condition. The JSON value is `null`; Rust also shows `None`, Ruby `nil`, Java `Optional.empty()` and Go `""`. The field is `Match.Condition` in C# and Go, and `request_match.condition` in Rust.